The local session endpoints of the Compliance API, which return sessions on users' machines, behave differently in a Claude Enterprise organization that has HIPAA readiness enabled. Only Cowork and Claude Code sessions come back. Local sessions from every other product, including Claude for Microsoft 365, Claude Science, Claude in Chrome and the Google add-ins, are not returned. Session content that is captured in such an organization is stored for 30 days.